# Decision Guide: When to Take Anthropic's Prompt Evaluations Course

Prompt evaluations is a nine-lesson Anthropic course stored in the `prompt_evaluations` folder of the anthropics/courses GitHub repository. The cases below help match it to a learner's goal.

**If the goal is to measure prompt quality,** this is the relevant course. It teaches how to write production prompt evaluations ("evals") that measure the quality of prompts, and how to implement evaluations in workflows with the Anthropic API.

**If the earlier courses are unfinished,** consider the order that the repository suggests for its five courses. Anthropic API fundamentals is first, the Prompt engineering interactive tutorial is second, and Real world prompting is third. Prompt evaluations holds the fourth position.

**If the goal is implementing tool use with Claude,** the fifth course, Tool use, covers that subject. The suggested order places it directly after Prompt evaluations.

**If people will do the grading,** lesson 2 applies. It covers human-graded evals written with Anthropic's Workbench.

**If code will do the grading,** lesson 3 covers code-graded evals.

**If a model will do the grading,** lessons 8 and 9 cover model-graded evals, and both use promptfoo, which the course introduces in lesson 5.

**If the task being evaluated is classification,** two lessons apply. Lesson 4 teaches a classification eval, and lesson 6 returns to the topic with promptfoo.

These lesson numbers show where a topic is taught. Anthropic still recommends beginning with lesson 1, "Evaluations 101", since later lessons build on key concepts from earlier ones.